**Two skills, similar popularity, very different counts**

*We're on customer-managed encryption keys. One skill that Claude picks up by itself shows healthy numbers in the Claude Enterprise Analytics API. Another, which people launch manually, looks dead. Should we retire it?*

Don't decide that from these numbers. With customer-managed encryption keys, a skill that a user starts in Claude Code or Cowork by typing a slash command, such as `/skill-name`, goes uncounted. The gap affects skill usage and also the Cowork skill counts in user activity. Skills that Claude invokes without a slash command are still counted, which explains your contrast. Anthropic omits such details to protect your data, so these counts can be zero or lower than actual use.